A logistics company wants its freight-planning agents to run on a server that its own infrastructure team operates. A developer on that team searches for a way to start and finds only a notice about requesting access.

What she needs is self-hosted Claude Managed Agents, in which you run the Claude Managed Agents server yourself. Access is by request: contact your Anthropic account team to ask for it.

The route is different when her company has already been approved. A person who belongs to a Claude Console organization that already has access signs in to the Claude Console at https://platform.claude.com, switches to that organization, and then reloads the documentation page that showed the notice. So she first asks colleagues whether one of their Console organizations has access, and if none does, she writes to the Anthropic account team.